**How is Carta Healthcare's extraction pipeline laid out? Which Claude models do what?**

Carta Healthcare implemented it in two phases, according to Anthropic's case study. In the first, Claude Haiku 3.5 and Claude Sonnet 4 extracted relevant information from medical documentation, covering both structured data and unstructured clinical notes. In the second, Claude Sonnet (the case study gives no version for this phase) synthesized all the extracted evidence, scored and ranked it, and formulated suggested answers to clinical registry questions. The case study says this design improved accuracy and reduced the validation burden on abstractors, the trained staff who pull registry answers from patient records. They now validate findings rather than hunt for them.